**Our company has three Anthropic organizations linked together in the Verification Portal, and I'm Admin in only the one I'll link from. That's the only one that matters, correct?**

Not correct. You need a role that can link cloud accounts in every organization that's linked to yours in the Verification Portal, so Admin in one of the three falls short. The qualifying roles are:

- **Claude Console:** Admin
- **Claude Team or Claude Enterprise plan:** Owner or Primary Owner

Get a qualifying role in the other two organizations before you begin, or have someone who already holds one in all three link the AWS account, Google Cloud project or Azure subscription.